The very first upload of a bakery wholesaler's production-planning plugin ended in a `503`, with a header that seemed to say not to retry. The developer is unsure whether to wait, recreate the plugin, or give up.

When Create a plugin in Claude Platform's Plugins API returns `error_code: "registration_pending"`, the plugin was created, but its skills were not fully registered with claude.ai, so members cannot use them yet. Sending the create again only returns `409 plugin_name_taken`. Take the ID from `details.plugin_id` in the error and upload the same files as a version of that plugin through Create a version.

Do this even when the response carries `x-should-retry: false` and even while the first version's content scan is still `processing`. If the new upload succeeds, continue with the version in its response. It is normally served at once, so content scanning can cost members the plugin.